**Uses of the GoCardless plugin for Claude**

The GoCardless plugin for Claude, found in the Claude marketplace on claude.com, has four uses named in its listing. It can be used to generate integration code for the GoCardless payment API, to set up payment pages, and to handle recurring billing. The fourth use is following best practices in two areas, error handling and security.